**`limit` on Bedrock List Sessions**

`limit` is an optional int32 query parameter of the beta List Sessions endpoint for Managed Agents on Amazon Bedrock (`GET /anthropic/v1/sessions`). It sets the maximum number of results per page. The default is 100 and the maximum is also 100, so the parameter can shrink a page below the default size but cannot enlarge it. The request below asks for at most 25 sessions.

```http
GET /anthropic/v1/sessions?limit=25
```